**Q: When I'm learning an unfamiliar project with Claude Code, should I jump straight to the part I'll be working on? Also, the team's jargon is losing me.**

Go from wide to narrow. With a new codebase, ask Claude Code broad questions first, such as "give me an overview of this codebase", and then narrow down to specific areas, for example "how is authentication handled?".

Two other requests help during this exploration. Ask Claude about the coding conventions and patterns that the project uses. For the jargon, request a glossary of project-specific terms. That vocabulary is useful again later, because using the project's domain language helps when you ask Claude Code to find the code for a particular feature.